The account's ID field in the form that adds Sign in with Claude (beta) to a logged-in account names the account to be linked. On submission, the server proceeds only if that ID equals the account logged in to this browser's session. It then stores the session's account ID on the server alongside `state`, `nonce` and the code verifier, the values created in Step 1 for the authorization request. After the link is made or an error is shown, the server deletes all four so that nobody can reuse them.